# How to Make a Claude Code Hook Respect Plugin Settings

The plugin-settings skill in the plugin-dev toolkit (repository anthropics/claude-plugins-official) shows how a plugin's hook, a piece of event-driven automation, can read a settings file in bash. That file sits at `.claude/<plugin-name>.local.md` and has two parts: YAML frontmatter between `---` lines for the settings, then a markdown body of human-readable notes or instructions. The steps below use `.claude/my-plugin.local.md`.

**Step 1: Skip the hook when there is no settings file.** A missing file means the plugin is not configured, so the script leaves with `exit 0`.

```bash
if [[ ! -f ".claude/my-plugin.local.md" ]]; then
  exit 0  # Not configured, skip hook
fi
```

**Step 2: Capture the frontmatter.** This `sed` command prints the lines lying between the `---` markers and drops the markers themselves.

```bash
FRONTMATTER=$(sed -n '/^---$/,/^---$/{ /^---$/d; p; }' ".claude/my-plugin.local.md")
```

**Step 3: Pull out one setting.** `grep` selects the line that begins with `enabled:`, and a second `sed` removes the key so that only the value remains.

```bash
ENABLED=$(echo "$FRONTMATTER" | grep '^enabled:' | sed 's/enabled: *//')
```

**Step 4: Gate the hook's logic.** The work runs only when the value equals `"true"`.

```bash
if [[ "$ENABLED" == "true" ]]; then
  # Hook is active
  # ...
fi
```

**Step 5: Restart after changing a setting.** Users can edit the file by hand, for example with `vim .claude/my-plugin.local.md`. Hooks can't be hot-swapped, so an edit takes effect only after the user runs `exit` to leave Claude Code and `claude` to start it again.